**Dialogue: a student and an instructor cite Claude Haiku 4.5 in a course report**

*Student:* My report compares chat assistants, and one of them is Claude Haiku 4.5. I want to quote the instructions it runs under when people chat with it. Are those public?

*Instructor:* Those instructions are called a system prompt. The one Claude Haiku 4.5 uses on claude.ai and the Claude apps is in the system prompts release notes, at https://platform.claude.com/docs/en/release-notes/system-prompts/overview#claude-haiku-4-5. Say in your citation that it is the prompt for those products.

*Student:* Is the system card another name for the same thing?

*Instructor:* No, the names are close but the contents differ. The system card reports the safety evaluations of Claude Haiku 4.5 and the deployment decisions made for it. Your safety chapter should cite https://www.anthropic.com/claude-haiku-4-5-system-card.

*Student:* I described it as the newest Haiku model. Is that right?

*Instructor:* Change that sentence. Claude Haiku 5.5 is the current Haiku model. Claude Haiku 4.5 dates from October 15, 2025, and is now legacy, though still active. It will not be retired before October 15, 2026, and developers using it are encouraged to consider migrating to Claude Haiku 5.5.

*Student:* My methods chapter also has to say exactly which version I tested through the Claude API, and I keep mixing up the naming terms.

*Instructor:* There are three to learn: model IDs, aliases and pinned snapshots. The Model IDs and versioning page explains how each works, at https://platform.claude.com/docs/en/about-claude/models/model-ids-and-versions. For Claude Haiku 4.5, the pinned snapshot to write down is `claude-haiku-4-5-20251001`.